**Pairing Claude Sonnet 5 with an Opus advisor (Python SDK)**

To have `claude-sonnet-5` do the work while `claude-opus-5-6` offers planning advice, a Messages API request needs two model IDs in two places. The working model, or executor, goes in the request's own `model` argument. The consulted model, or advisor, goes in a tool entry:

```python
import anthropic

client = anthropic.Anthropic()

response = client.beta.messages.create(
    model="claude-sonnet-5",  # executor
    max_tokens=16000,
    betas=["advisor-tool-2026-03-01"],
    tools=[
        {
            "type": "advisor_20260301",
            "name": "advisor",
            "model": "claude-opus-5-6",  # advisor
        }
    ],
    messages=[
        {"role": "user", "content": "Plan and write a log parser in Python."}
    ],
)
```

That tool entry is the advisor tool, a beta feature identified by the type `advisor_20260301`.